**Q: I've set up plenty of workflows, and extra agents usually mean extra complexity. Why would a firm bother with Claude subagents?**

Anthropic's guide to Claude for the legal industry gives two reasons. Subagents, the narrowly scoped helper agents that Claude delegates bounded jobs to, each run in their own context window, so they keep long matters from overloading a single one. They also have their own tool access, which lets firms put tighter tool restrictions on the parts of a workflow that touch sensitive systems.

They can arrive prepackaged, too. Plugins, the installable packages for a practice area, can include subagents alongside skills and connectors, so that the practice area ships with the right helpers built in.